The `org_security_control_attestation_updated` activity type in the Activity Feed of Anthropic's Compliance API adds five fields to the standard Activity fields: `control`, `action`, `status`, `previous_status`, and `review_date`. All five are strings. Among them, `control` is the identifier of the security control that the Security posture attestation applies to, for example `oauth_conditional_access` or `directory_sync_enabled`. Code should treat that identifier as an opaque string.